# Closed and open loopback compared: Anthropic Sandbox Runtime on Windows

Anthropic Sandbox Runtime (`srt`) filters a sandboxed command's network traffic through a proxy that applies a domain allowlist. On Windows, where support is in alpha, loopback is in one of two modes, closed or open, and `network.allowLocalBinding` names the mode.

| | Closed (default) | Open |
|---|---|---|
| Connections to `localhost` | Only the sandbox's own proxies | Services listening on loopback |
| `no_proxy` variable | Not set | `no_proxy=localhost,127.0.0.1,::1` |
| HTTP requests for `localhost` | Sent to the proxy, decided by the domain allowlist | Sent directly by proxy-aware clients, bypassing the filtering proxy |

In the closed mode, development servers, databases and servers started by other sandboxed commands all refuse to be connection targets for a sandboxed command. Because `no_proxy` is absent, an HTTP client treats a `localhost` URL like any other URL and hands it to the proxy.

In the open mode, the sandbox sets `no_proxy` in lower case only, matching the other proxy variables, so that clients which honour proxy settings connect straight to local servers.

Opening loopback does not open the wider network. Every non-loopback address remains blocked, including the LAN address of the machine itself. Port `1` on loopback is kept blocked too, which gives the sandbox a way to check its own fence.

The other platforms differ in one respect. What open loopback exposes on Windows is the same as on macOS with `network.allowLocalBinding` turned on. Linux takes another approach and gives the sandbox a loopback of its own.